Updating an email through the Zoom Mail API is listed under a `write` scope, `email:write:modify_msg`. Two other write scopes sit beside it: `email:write:send_msg` for sending an email and `email:write:msg` for creating one. Deleting an email calls for `email:delete:msg`, fetching a specified email for `email:read:msg`, and listing the mailbox's emails for `email:read:list_msgs`. An `:admin` variant, like `email:write:modify_msg:admin`, accompanies every scope. The mapping is given in the Messages table of the granular OAuth scopes reference in the Zoom plugin of Anthropic's knowledge-work-plugins repository.